**Can a web search or web fetch result record what invoked the tool?**

*Beta Messages API. Is there a field on these result blocks for whether the model or code execution made the call?*

Yes. Both the `web_search_tool_result` and `web_fetch_tool_result` input blocks in the beta Messages API accept an optional `caller` field, which takes one of three object types:

- `BetaDirectCaller`, with `type: "direct"`, is a tool invocation directly from the model.
- `BetaServerToolCaller`, with `type: "code_execution_20250825"` and a `tool_id`, is a tool invocation generated by a server-side tool.
- `BetaServerToolCaller20260120` has `type: "code_execution_20260120"` and a `tool_id`.

The `caller` value for the second case looks like this:

```json
{"type": "code_execution_20250825", "tool_id": "srvtoolu_abc123"}
```

Because `caller` is optional, either block can be sent without it.